`thinking.block_binding.prefix_mismatch_behavior` set to `"drop_block"` keeps a Claude API request succeeding when replayed thinking no longer matches the conversation before it. It does not clean the stored history: the `thinking` and `redacted_thinking` blocks remain there. That makes the setting insufficient once a secret, personal data that must be deleted, or injected text has been taken out of a conversation. Any of those blocks can repeat the text, and a developer cannot read or edit what is inside them. Delete each one that comes after the text first appeared, or all of them when the text was in `system` or `tools`.